A total of 248 cache-write tokens in a Claude API response doesn't say how many went to the 5-minute cache and how many to the 1-hour cache. Prompt caching reports that split separately inside `usage`:

```json
"cache_creation": {
  "ephemeral_5m_input_tokens": 148,
  "ephemeral_1h_input_tokens": 100
}
```

Adding the two values reproduces `cache_creation_input_tokens`, here 248. The object that holds the per-lifetime breakdown is `cache_creation`.